**I can't find a "memory deleted" type to subscribe to in the Managed Agents webhook settings. How do I hear about memories vanishing with their store?**

Subscribe to `memory_store.deleted`. Deleting a memory store cascades to the memories and memory versions inside it, and that single event stands for the entire cascade. No per-memory event follows, and none exists to subscribe to: individual memories and memory versions emit no webhooks at all.

When `memory_store.deleted` arrives, drop everything that your application tracks under that store. There is no object left to fetch, so the event is final. It also fires when the deleted store had already been archived. For per-memory change tracking while a store still exists, poll the memory-versions endpoints.